**Adaptive playback mode**

Adaptive is the playback mode that Anthropic calls the best default for most use cases when replaying recorded computer use demonstrations. It is one value of a strictness parameter included in the context prompt, alongside Strict and Goal-oriented. In this mode Claude is told to use the demonstration as a guide but adapt to UI changes. According to "Best practices for computer and browser use with Claude" (May 13, 2026), Adaptive handles minor layout shifts, updated button labels and reorganized menus gracefully.